`tags` in the Claude Compliance API List chats response (`GET /v1/compliance/apps/chats`) maps the text of each tag key to the text of its value, covering only tags set on the chat itself and leaving out a project's tags. The map is empty in four cases: the chat has no tags, `deleted_at` is set, the chat is currently in a project, or its tags aren't served. An empty map is therefore not proof that the chat is untagged.